The saas-msa-review skill of Anthropic's commercial-legal plugin sets rules for teams that have matter workspaces enabled. Claude is to load the active matter's `matter.md` file for matter-specific context and overrides, and to write its outputs to the matter folder:

```
~/.claude/plugins/config/claude-for-legal/commercial-legal/matters/<matter-slug>/
```

The skill also says never to read another matter's files unless `Cross-matter context` is `on`.